**I'm guessing the LegalZoom connector for Claude has lookup tools for things like whether I'm entitled to a consultation and when attorneys are free. Am I right?**

Yes, going by the tool names on its Claude marketplace listing. Four of the connector's eight tools fit that description. `check-attorney-consultation-entitlements` covers consultation entitlements, and `get_attorney_availability` covers attorney availability, the two things you guessed. The other two are `get_consultation_topics`, which by name covers the topics for a consultation, and `get_valid_locations`, which by name covers valid locations. The listing gives the names without describing each tool, so these purposes are read from the names themselves.